**Troubleshooting: four surprises with the Claude API and an LLM judge**

These entries reflect the Claude Cookbook guide "Retrieval augmented generation" of July 2, 2024, which was written for older Claude 3 models.

**Symptom: a ping event turns up in the middle of a stream.**
Nothing is wrong. A raw HTTP streaming response opens with `message_start`, runs a start, delta and stop sequence for every content block, follows with `message_delta` events and closes with `message_stop`. Ping events can be interleaved anywhere in that sequence, and a client has to tolerate them wherever they fall.

**Symptom: the response ends partway through a tool use block.**
A tool use block is the part of a response in which Claude asks for a tool to be run. When it is incomplete, raise the `max_tokens` parameter so that Claude returns the whole block. Do not pull partial information out of the fragment and run the tool client-side. That workaround is not the recommended approach and could produce errors or unexpected behavior.

**Symptom: a set of 12 images that fits one API request is too many for one claude.ai turn.**
The two surfaces had different limits. As of July 2024, the Claude API accepted up to 20 images per request, and the claude.ai interface accepted 5 images per turn.

**Symptom: an evaluation log shows an XML error.**
An LLM judge is a model that grades another model's answers. The guide's judge, Claude 3.5 Sonnet, returned its verdicts as XML, and parsing failed on one question of the recorded run:

```
ERROR:root:XML parsing error: mismatched tag: line 3, column 601
```

The run logged the failure and went on to the remaining questions. A harness that parses judge output as XML should expect an occasional malformed verdict.